A data engineer named Priya receives her agent's plan as nested data and keeps mistyping key names, which her editor cannot catch. She wants a real object with attributes.

In the Python Claude Agent SDK, structured outputs deliver schema-validated data in the result message's `structured_output` field, and Pydantic turns it into a typed instance. Three checks come first: the message is a `ResultMessage`, `message.is_error` is false, and `message.structured_output` is present. Then she calls `model_validate`.

```python
from pydantic import BaseModel
from claude_agent_sdk import query, ClaudeAgentOptions, ResultMessage

class FeaturePlan(BaseModel):
    summary: str

async def main():
    try:
        async for message in query(
            prompt="Plan dark mode support",
            options=ClaudeAgentOptions(output_format={
                "type": "json_schema",
                "schema": FeaturePlan.model_json_schema(),
            }),
        ):
            if (
                isinstance(message, ResultMessage)
                and not message.is_error
                and message.structured_output
            ):
                plan = FeaturePlan.model_validate(message.structured_output)
                print(plan.summary)
    except Exception as error:
        print(f"Session ended with an error: {error}")
```

The `except` is there because a single-shot `query()` raises after yielding an error result.